**What a Claude Code hook can learn when Claude finishes responding**

At the end of a response, a handler may need four things: whether a stop hook already caused Claude to continue, what Claude last said, which tasks are in flight, and which wakeups are scheduled. Claude Code passes these as `stop_hook_active`, `last_assistant_message`, `background_tasks`, and `session_crons`, in that order of meaning. They arrive in the JSON input alongside the common input fields. The event that delivers them is `Stop`, identifiable by this value:

```json
{ "hook_event_name": "Stop" }
```